# Incident review (hypothetical): the one-line model swap

**Scenario.** A team runs a browser-automation agent on the Claude API with Claude Fable 5. The agent declares the `computer_20251124` computer use tool and uses the advisor tool, a beta feature in which the model handling the request (the executor) is paired with a second model (the advisor). An engineer ships this Python change and nothing else:

```python
model = "claude-fable-5"  # Before
model = "claude-fable-5-2"  # After
```

**Finding 1: the advisor was left on Claude Opus 5.5.** A Claude Fable 5 executor accepts that advisor, but a Claude Fable 5.2 executor answers with a 400 error. An advisor on Claude Fable 5 would have failed the same way. *Action:* set the advisor's `model` to `claude-fable-5-2` or `claude-mythos-5-2`, the only two accepted values, in the same change as the executor's.

**Finding 2: the computer use tool was rejected.** Claude Fable 5.2 returns a 400 error for `computer_20251124` on every platform except Amazon Bedrock. *Action:* declare `computer_toolset_20260801` and update the agent loop for that toolset.

**Finding 3: nobody looked at rate limits.** The team had sized its traffic against the limit that Claude Fable 5 shares with Claude Fable 5.1. Claude Fable 5.2 has a rate limit of its own. *Action:* check it before any production traffic moves.

**Finding 4: capacity planning assumed Priority Tier.** The organization's Priority Tier commitment applied to Claude Fable 5, which Priority Tier supports. Claude Fable 5.2 isn't supported there. *Action:* plan capacity for the newer model separately.

The first two findings surface as errors on a test request. The last two are planning checks to complete before the switch.